Back from a long weekend, epidemiologist Farah finds Claude asking permission to use her lab's server again. Earlier, the same server had dropped offline overnight and returned without any prompt.

Both behaviors are normal for a machine connected to Claude Science with remote control, the one-command HTTPS connection. A machine that sleeps or goes offline can reconnect to the chat by itself, even days later, until Farah disconnects it.

She has to allow it again in these cases:

- The machine restarts.
- Her chat hasn't used it for three days. On a machine running Claude Code 2.1.358 or earlier, the period is one day instead of three.
- Several of her chats are connected to it, in which case as little as four hours without use can be enough.

Her long weekend passed the unused-time limit, so allowing the machine again lets the work continue.